**List Memory Versions and Retrieve a Memory Version (Claude API beta)**

List Memory Versions and Retrieve a Memory Version are GET operations in the Claude API beta reference. The first lists memory versions, and the second fetches one by its `memory_version_id`. Both paths sit under the memory store, not under an individual memory, so neither contains a `memory_id`.

```
GET /anthropic/v1/memory_stores/{memory_store_id}/memory_versions
GET /anthropic/v1/memory_stores/{memory_store_id}/memory_versions/{memory_version_id}
```